Kenji's data-cleaning server borrows the client's language model, nudges the client toward a preferred model, and lets that model call tools along the way. He has flagged the main request types as outgoing and assumes the helper types for tools and model choice are safe.

They are deprecated as well. SEP-2577, the Model Context Protocol (MCP) proposal created 2026-04-14 with Final status, covers Sampling (servers requesting LLM completions from the client) including these types: `ToolChoice`, which controls model tool selection during sampling; `ToolUseContent` and `ToolResultContent`, the tool use and tool result content blocks in sampling messages; `ModelPreferences`, the server's preferences for model selection; and `ModelHint`, hints for model selection.

Kenji adds all five to his migration list. They remain in the schema during the deprecation period. A direct LLM provider integration would give his server full control over model selection. The current specification is authoritative.